**Q: Why won't MCP just support two or three approaches to the same problem and let developers pick whichever they like?**

Because of a Model Context Protocol (MCP) design principle called "convergence over choice," which holds that there should be one way to solve a problem in MCP. Supporting multiple approaches fragments the ecosystem, so MCP picks a single well-designed path. The cost is that harder decisions have to be made upfront, and MCP accepts that cost in exchange for a more cohesive protocol.

There is still a place to try things out. Extensions are where convergence gets tested, and the specification is where it gets committed.